When Claude needs to call AWS APIs and you want its permissions controlled by an IAM role, AWS can trade Claude's signed identity token for temporary credentials. Two pieces make that possible: an IAM OIDC identity provider, through which AWS accepts the token, and a role with a trust policy naming Anthropic's issuer and your organization. Claude Tag calls this the AWS role connection type of Federated agent access.